The security boundary is one reason to promote an action from bash to a dedicated tool in a Claude API agent. Actions that require gating are natural candidates, and reversibility is a useful criterion for finding them. External API calls, sending messages and deleting data are hard to reverse, so they can be gated behind user confirmation. Gating a `send_email` tool is easy. Gating the following is not:

```
bash -c "curl -X POST ..."
```